Eight months into running a recipe-scaling tool for bakeries, its developer connects the company's own encryption key to the production Claude Platform workspace. He expects two things: that everything already stored is now covered, and that he can adjust how long data is kept next sprint.

Both expectations need correcting. A customer-managed encryption key (CMEK) is a key held in your key management service (KMS), and once attached it protects data written after the key takes effect. He should describe its coverage as starting from that point.

Attaching has a second effect on Claude Platform: it locks the workspace's data retention setting. Since the attachment can't be reversed, and the key can't be removed or replaced, detaching isn't a way to unlock that setting. The right order is to review the retention setting first and attach the key only when the setting is what he wants.